Booking a meeting room by asking Claude is the goal of a fictional company whose staff need that ability, and the company gets there by building an MCP server. MCP stands for Model Context Protocol. This scenario, which comes with no downloads and nothing for the learner to run, is the running example in the lessons of Claude Academy's course on building an MCP server.